# Intake script for MCP tunnel support tickets

Ask these questions in sequence when someone reports that an MCP tunnel on Claude Platform "doesn't work."

**1. Has your team been given access?** The feature is in research preview. Anyone who hasn't requested it starts at https://claude.com/form/mcp-tunnels.

**2. Can you select the tunnel in the agent's MCP server picker?** A "no" has two possible explanations. The picker shows only tunnels that belong to the session's workspace, so the session may need to be opened in the workspace where the tunnel was created. It also hides tunnels that lack an active certificate, in which case the reporter registers a CA certificate.

**3. How did you test it?** Some reporters paste a `wrong version number` error from `curl https://<proxy>:8080`. That output doesn't indicate a defect. The proxy, which routes tunnel traffic to the MCP server, listens for plaintext WebSocket on that port and carries TLS inside the stream. Ask for a retest through the Messages API or a Managed Agent.

**4. Which layer failed?** A request can break in three places, and they are diagnosed in this order: the outbound connection to the tunnel edge, then the inner TLS from Anthropic to the proxy, then routing and IP validation toward the upstream MCP server.

**5. Did the caller get HTTP 500?** Request the logs from cloudflared, the component that connects out to the tunnel edge. If they contain `No ingress rules were defined`, cloudflared has no local target. The reporter adds two things to the cloudflared service: `--url http://localhost:8080` and `network_mode: "service:mcp-proxy"`.